**Migration notes: updating a Python report generator for `claude-sonnet-5`**

An older script ended its `messages` list with a partial assistant message to steer the output, and it asked for a very long answer in one non-streaming call. Both habits had to change.

**Remove the prefill.** Prefilling means sending a last message with the assistant role for the model to continue. Claude 4.6 and later models, along with Claude Mythos Preview, reject it with a 400 `invalid_request_error`:

```json
{
  "type": "error",
  "error": {
    "type": "invalid_request_error",
    "message": "This model does not support assistant message prefill. The conversation must end with a user message."
  }
}
```

The replacements are system prompt instructions, `output_config.format`, or structured outputs on models that support that feature.

**Stream the long answer.** A large `max_tokens` should be paired with the streaming Messages API or the Message Batches API. Some networks drop idle connections after a variable period, and the request can then fail or time out with no response from Anthropic. Requests over 10 minutes are the clearest candidates.

The script has no use for individual stream events, so the Anthropic Python SDK consumes them:

```python
client = anthropic.Anthropic()

with client.messages.stream(
    max_tokens=128000,
    messages=[{"role": "user", "content": "Write the full quarterly report..."}],
    model="claude-sonnet-5",
) as stream:
    message = stream.get_final_message()

print(next(block.text for block in message.content if block.type == "text"))
```

`get_final_message()` returns the complete `Message` object, identical to a non-streaming result, so the code that formats the report stayed as it was.